**How do I turn Claude Code's safety_event back on?**

*Q: Our alert on `claude_code.safety_event` went quiet after we upgraded. Which environment variable re-enables it?*

None does. Claude Code no longer sends the `claude_code.safety_event` OpenTelemetry event: v2.1.312 and later never emit it, and there is no setting that brings it back.

Move the alert to `claude_code.tool_decision`, the event logged when a tool permission decision is made. Refused calls have `decision` set to `"reject"`, and with `OTEL_LOG_TOOL_DETAILS=1` the `tool_parameters` attribute shows which command was refused. Note one gap: most Read, Write and Edit calls refused by a `Read` or `Edit` deny rule are still refused but produce no `tool_decision` event.